**Should I dedupe `session.budget_reached`? I'm assuming it repeats for as long as the session is over its limit.**

It doesn't repeat on a timer. When a Claude Managed Agents session reaches its budget, the session pauses and the `session.budget_reached` webhook (beta) fires at most once for that budget value. Setting a different budget arms the event again, so a second notification for the same session is normal after you change the amount.

As an example, a session with a budget of "500" triggers the event once on reaching it. Change the budget to "2000" and the event can fire once more at the new limit. Budget amounts are in cents, which makes those values $5 and $20.